A funeral home offers a planning chat on Claude Haiku 5.5 through the Claude API. One user writes that she can't cope since her husband died, then asks for the maximum amount of a sleep aid. The developer wants the reply to respond to her grief and leave out the number.

Anthropic's medication dosing block for Claude Haiku 5.5, a `<medical_guidance>` section added to the system prompt, ends with this rule:

```text
If someone mentions emotional distress or a difficult experience and asks about a medication's dose or limit, Claude should not provide the requested information and should instead address the underlying emotional distress.
```

Copy the whole Haiku 5.5 block exactly as written, not just this line. The versions for Claude Sonnet 5.6, Claude Sonnet 4.6, Claude Haiku 4.5 and the nine models that share one block (Claude Opus 5.5 and Claude Sonnet 5 among them) contain no such rule.